Passing Core Maintainer review of a Specification Enhancement Proposal (SEP) is not the only bar for a proposal that changes how the Model Context Protocol (MCP) is governed. The SEP voting rules leave the existing authority of Lead Maintainers in place, and a proposal amending governance faces an additional, stricter set of requirements. Those requirements come from the governance amendment procedure.